A status line in Claude Desktop is a line of text above the message box that comes from a program. The administrator installs the program on the user's device, Claude Desktop runs it, and the app shows the line that it prints. It is one of two places for a custom warning before an LLM gateway's spend limit. The other is the `banner` configuration key, which shows a notice across the top of the app window.